Nadia, a network engineer at a manufacturer, has two tickets open. One asks that the company's Claude be restricted to known network addresses. The other reports staff on the office network signing in to Claude organizations that the company never approved. They look alike, but Claude Enterprise answers them with two different controls.

IP allowlisting provides network-level access control by restricting Claude to approved IP ranges, which resolves the first ticket. Tenant Restrictions prevent users from accessing unauthorized Claude organizations from the company's network, which resolves the second. The distinction lies in what each control limits: IP allowlisting concerns the addresses from which Claude is accessed, while Tenant Restrictions concern which Claude organizations people can reach while on the company's network. Nadia assigns one control to each ticket.